Marta builds inventory software and does all of her work inside VS Code. Her company runs an LLM gateway, a proxy between Claude Code and the model provider, and the gateway team has handed her a URL and a token. She wants the editor integration to use them.

The Claude Code VS Code extension takes gateway variables from the `claudeCode.environmentVariables` setting. Marta runs the **Preferences: Open User Settings (JSON)** command and adds the variables as an array of objects, each with a `name` and a `value`:

```json
{
  "claudeCode.environmentVariables": [
    { "name": "ANTHROPIC_BASE_URL", "value": "https://llm-gateway.example.com" },
    { "name": "ANTHROPIC_AUTH_TOKEN", "value": "sk-gateway-key" }
  ]
}
```

Saving the file does not finish the job. To apply the saved setting, she opens the Command Palette and runs **Developer: Reload Window**.